An aquarium-care app written in PHP assumes that any very short Claude reply means the request was turned down. The length check is a guess, and it flags honest one-line answers such as "Yes, feed them daily."

The Claude API reports a refusal explicitly. In the Anthropic PHP SDK, the returned message has `$message->stopReason === 'refusal'`, and the response then includes structured details in `$message->stopDetails`. Code confirms that `stopDetails` is not null before reading from it:

```php
if ($message->stopReason === 'refusal' && $message->stopDetails !== null) {
    echo "Category: " . $message->stopDetails->category . "\n";
    echo "Explanation: " . $message->stopDetails->explanation . "\n";
}
```

The first condition identifies the refusal, and the second guards access to the details. The `category` value may itself be null. With this check in place, the app can drop its character count.